**"Yes, but ask again next time" in Claude Code**

"Yes, but ask again next time" is an answer that Claude Code 2.1.284 added to a prompt in auto mode, one of its permission modes. The prompt appears before a read outside the working directories. Choosing this answer allows that single read to go ahead, and the user is still asked about later reads outside the working directories.